**We're adding background compaction next sprint. Does anything change for thinking blocks?**

*Until now we've used compaction on demand to summarize everything while the app waits, and we never worried about thinking validity.*

It may. Compaction on demand (beta, Claude API) has conditions that keep thinking valid in the turns you keep, and they matter only when two things are both true. First, your application sends thinking blocks back on a model with preserved thinking. Second, it keeps recent turns or compacts in the background. Your current loop does neither of those two, so skipping the conditions was correct. Background compaction meets the second test. If you also send thinking blocks back on such a model, learn the conditions before shipping. If you don't, you can keep skipping them.